**Worked example: pricing a Claude Team plan at launch terms**

Two figures governed the cost of the Claude Team plan when Anthropic announced it on May 1, 2024: a price of $30 per user per month and a minimum of 5 seats. The monthly total was the seat count multiplied by $30.

- A team of 5 met the minimum exactly: 5 × $30 = $150 per month.
- A team of 12 paid 12 × $30 = $360 per month.
- A group of 3 fell short of the minimum, since the plan required at least 5 seats.

Suppose the team of 12 reviews legal contracts and handles customer support inquiries. Three features of the plan bear on that work.

First, each of the 12 members has greater usage than a Claude Pro user, which Anthropic said allows significantly more chats with Claude per teammate.

Second, the plan launched with a 200K context window. A context window is the amount of material a model can take into account at once. Anthropic said this size lets businesses process long documents such as legal contracts and research papers, discuss complex topics such as financial forecasting and product roadmapping, and maintain multi-step conversations such as customer support inquiries and project planning discussions.

Third, whoever manages the 12 seats has administrative tools for user and billing management, which Anthropic credited with easier onboarding and less overhead.